A museum's audio-guide team added a second agent for its children's tour. The pull request merged, the pipeline ran, and edits to the older agent went through, yet the new one was never created.

Their pipeline ran the `ant` CLI's `ant apply` command (CLI 1.30.0 or later), which syncs Claude API resources with files in a repository, like this:

```bash
ant apply --yes
```

Given no path, the command reconciles only the files that `claude-lock.json` already tracks. That lockfile records which resource each file created, and a freshly added file has no entry there, so it is skipped. Naming the project directory makes the command pick up new files too:

```bash
ant apply --yes .
```

In CI, this form belongs on the default branch, after a merge. The `--yes` flag applies without a confirmation prompt, which a job with no terminal needs.